Players of a live trivia game get only seconds per round, so the game's developer runs Claude with fast mode. She is adding a second attempt for declined requests and has no idea whether that attempt will be as quick as the first.

On Claude Platform, the second attempt is a fallback attempt, and when fallback is combined with fast mode, rules determine the speed at which it runs. What to set is specified for each way of falling back. The platform offers server-side fallback through the `fallbacks` request field and client-side fallback through SDK middleware, so the developer first decides how the trivia game will fall back. She then opens the Fallback with fast mode reference, finds the speed that applies to the attempt, and sets what is listed for her chosen way.